A developer who wants JSON output from Claude by means of tools has three things to get right, according to a July 2, 2024 reference answer in the Claude Cookbook's retrieval augmented generation (RAG) guide. Provide one tool only. Phrase its name and description from the model's point of view. Set the Claude API's `tool_choice` parameter explicitly. Advice limited to defining the schema, handling errors and testing missed these points, and an answer of that kind was judged incorrect by Claude 3.5 Sonnet in the recorded evaluation.